**`fileCheckpointingEnabled` (Claude Code setting)**

`fileCheckpointingEnabled` tells Claude Code whether to snapshot the files Claude edits so that the `/rewind` command can restore them. It is a Boolean with a default of `true`, so snapshots are taken unless something turns them off. The key is accepted in any settings file: user (`~/.claude/settings.json`), project (`.claude/settings.json`), local (`.claude/settings.local.json`), or the managed settings an organization deploys. A `-p` run or an Agent SDK session ignores the key, except that a managed `false` keeps checkpointing off there on Claude Code v2.1.331 or later.